**`hover` compared with `mouse_move` in the browser use tool**

`hover` and `mouse_move` both move the pointer in `browser_toolset_20260801`, the Claude API's browser use toolset, whose calls your application carries out in its own browser. They differ in what `target` accepts. `hover` takes any `Target`, so it can place the pointer over a coordinate or over a referenced element, and it does not click. `mouse_move` takes only a `CoordinateTarget`, so its destination is always a coordinate. Each also has an optional `tab_id` that defaults to the active tab.